**Q: We want to go on offense against a C&D, either suing first or attacking their registration. Will the ip-legal skill draft that for us?**

No. The cease-desist skill in Anthropic's claude-for-legal repository escalates both routes to outside counsel.

Option E, pre-empting with a declaratory judgment action or cancellation, fits when you face real business uncertainty, the claim is weak and your own forum helps. It creates a lawsuit and needs budget and leadership sign-off, so Claude is told to escalate per the practice profile and not draft.

Option F, filing to cancel the sender's mark at the TTAB (Trademark Trial and Appeal Board) or invalidate their copyright registration, fits when the rights themselves are vulnerable. The skill describes it as slow, expensive, public and separate from the dispute itself.